**Ending every session of one member in Claude for Government**

A `user.sessions_revoked` record returned by the Claude for Government Compliance API means that all sessions of a member were ended. To end a person's sessions this way, find that person on the Users page and open the menu on their row. The menu item that does it is **Sign out everywhere**, which release 2026.09.16.1 introduced.